Searching the SDK for a dedicated "approve" call turns up nothing useful for a developer writing a camping-gear rental assistant. She can already send the customer's question and assumes approvals travel some other way.

They travel the same way. In Claude Managed Agents with TypeScript, `user.message` and `user.tool_confirmation` both go through `client.beta.sessions.events.send`, and only the event inside the array differs. Agent and status events come back on `client.beta.sessions.events.stream`.

```typescript
const stream = await client.beta.sessions.events.stream(session.id);
await client.beta.sessions.events.send(session.id, {
  events: [{ type: "user.message", content: [{ type: "text", text: "Reserve a two-person tent" }] }],
});

// later, inside the loop over stream, for a paused tool call:
await client.beta.sessions.events.send(session.id, {
  events: [{ type: "user.tool_confirmation", tool_use_id: event.id, result: "deny" }],
});
```

Order matters at the start. The stream delivers only events that occur after it opens, so it is opened before the message is sent.